**Q: Quick check: `/fork` in Claude Code launches a subagent inside my current session, right?**

It used to, but Claude Code 2.1.212 changed that. From that release, `/fork` copies your conversation into a new background session while you keep working, and the copy gets its own row in `claude agents`. The in-session subagent that `/fork` previously launched became a separate command, `/subtask`. So the two commands divide the work this way: `/fork` for a copy of the conversation running as its own background session, and `/subtask` for a subagent within the session. The same release also made `/fork` name the copy after your prompt when the session has no title.